**Our nightly job tags product reviews with Claude, one Messages API call at a time, and the bill keeps growing. The tags aren't read until morning. Is there a cheaper route?**

Send that job through the Message Batches API at `POST /v1/messages/batches`. It accepts Messages API requests and processes them asynchronously at 50% of standard prices. Asynchronous means that you submit a group of requests, receive a batch ID, and come back later to collect the results. You trade immediate answers for half the cost. An overnight tagging run fits well, since most batches complete within 1 hour and the maximum is 24 hours. Check that your schedule can tolerate the 24-hour case. In the Go SDK, the entry point is `client.Messages.Batches.New`.